**Claude Code plugins as a way to share skills**

Plugins extend Claude Code with custom functionality that is designed to be shared across teams and projects. They are one of the main ways to distribute skills: a plugin goes to a marketplace, where other users can find and install it. This route is best when the skills aren't too project-specific and can be useful to community members beyond the author's immediate team.